`fallback` blocks change how a turn is replayed when a Claude API conversation continues. In a turn holding one, the client leaves out four kinds of block located before the final `fallback` block: `thinking`, `redacted_thinking`, client-side `tool_use`, and unpaired `server_tool_use`. The omission begins the first time the turn is sent back. The `fallback` block itself remains where it appeared. Preserved thinking, which verifies replayed thinking blocks, does not treat this omission as a problem.